**The usual fix says "bill it to yourself", and we can't**

*Anthropic restricted our org so that every Claude API request has to be paid for by a linked customer. What does that take off the table?*

Message Batches is out. For an organization that Anthropic has limited to billing customers in linked billing (beta), creating a batch returns a `403 permission_error`. That response carries no error code, so a handler that switches on codes won't recognize it.

The restriction also cancels a whole class of remedies. Several linked billing errors are normally solved by sending the request billed to you, such as a batched request that bills a customer or one that uses billable code execution features. Your organization can't pay for requests itself, so none of those fixes work for it.